Before applying routine backoff to a service-unavailable response from the Compliance API, check whether it falls outside the transient rule. On local session endpoints, an organization's settings or encryption key may be the cause instead of load. On Security posture, the failure may recur for a single organization. Two more cases show up in `error.details.error_code`: `organization_data_location_unknown`, and `deletion_not_run` when accompanied by `x-should-retry: false`. Together these make up the four excepted 503s.